**Weighing the evidence: can a higher Claude tier really cost less?**

The claim under examination is that adjacent Claude model tiers have overlapping cost bands, which makes it unsafe to search for a cheap configuration strictly from the bottom up.

*The measurement.* One program compared the top tier at low effort with the mid tier at medium effort.

| Draw of the top tier at low effort | Per-run cost relative to the mid tier at medium | Cases solved |
|---|---|---|
| One draw | about 0.8× | more than the mid tier |
| Another draw | about 1.5× | more than the mid tier |

*What it supports.* The higher tier landed on both sides of the lower tier's cost, so the bands overlap. That gives substance to a known blind spot. A bottom-up sweep that finds acceptable quality at a high price on a lower tier has no reason to escalate, and a cheaper, better option one tier up at low effort would go untested.

*What it does not support.* The mid-tier configuration was drawn only once. It also failed the quality floor, the minimum eval result required, so a bottom-up sweep in that program would have escalated anyway. The hazard was demonstrated; an actual miss was not observed.

*When the risk is taken deliberately.* A migration with funds for only one or two model-and-effort combinations cannot explore much. If its round-0 diagnostic also reads "exception class", testing the same-tier successor model at low effort straight away is defensible. The team doing so accepts that it may miss this inversion of tier order and cost order.